To package a local stdio MCP server with its runtime, for servers that must touch the local machine, the mcp-server-dev plugin in Anthropic's claude-plugins-official repository offers the `build-mcpb` skill, whose references describe the manifest format. The version described there is v0.4, last verified in 2026-03. On GitHub, the main branch of `anthropics/mcpb` holds the matching file, `schemas/mcpb-manifest-v0.4.schema.json`, which is the MCPB manifest schema.